In a code review for a print-shop ordering bot, a teammate suggests moving the whole service to the beta client. The reasoning is that the developer wants Claude's calls to the order tool held strictly to the tool's input schema, and the teammate assumes such a feature must still be in beta.

That move is unnecessary. Strict tool use on Claude Platform is non-beta in the Anthropic Java SDK. It runs on `client.messages()`, and the key types are the `Tool` class and its nested `Tool.InputSchema`, which describes the tool's input.

The bot keeps its imports from the non-beta package:

```java
import com.anthropic.models.messages.MessageCreateParams;
import com.anthropic.models.messages.Tool;
```

A second `MessageCreateParams` exists in `com.anthropic.models.beta.messages` for `client.beta().messages()`. The print-shop bot calls `client.messages()`, so the non-beta class shown above is the one that matches.